**Briefing: the Helius plugin in the Claude plugin marketplace**

Helius is a plugin for people who build on Solana, a blockchain, and who want to do that work with Helius. It has its own entry in the Claude plugin marketplace, found at claude.com/marketplace/plugins/helius.

The listing sums up the plugin in a single line: "Build on Solana with Helius — live blockchain tools, expert coding patterns, and autonomous account signup". That line names a purpose and then three things the plugin provides toward it.

The purpose comes first, and it is specific to one chain. The plugin is presented for Solana development, and Solana is the only blockchain the description names.

The three offerings follow:

1. **Live blockchain tools.** The listing calls these tools "live."
2. **Expert coding patterns.** These are patterns for writing code, and "expert" is the listing's own word for them.
3. **Autonomous account signup.** According to the listing, signing up for an account is something the plugin offers in autonomous form.

All three are claims made by the Helius marketplace listing about its plugin. Besides the description, the entry carries an install option, an item labeled "Plugin source", and an install count, which read 674 installs when the listing was recorded.